A gardening advice site has three levels of nested `try` blocks for handling Claude refusals. A loop is cleaner with fallback credit, the beta Claude API feature that bills a retry on another model at cache read prices when it sends the refusal's token.

This Python code builds (messages, token) attempts, stops at the first success, steps down on a 400 error and re-raises on the last attempt. The no-token attempt is skipped after server tools, since it would rerun them.

```python
def send(model, messages, token=None):
    return client.beta.messages.create(
        model=model,
        max_tokens=1024,
        cache_control={"type": "ephemeral"},
        messages=messages,
        fallback_credit_token=token or anthropic.omit,
        betas=["fallback-credit-2026-07-01"],
    )

def continuation(content):
    blocks = [block for block in content if block.type != "tool_use"]
    if blocks and blocks[-1].type == "text":
        blocks[-1] = blocks[-1].model_copy(update={"text": blocks[-1].text.rstrip()})
    return {"role": "assistant", "content": blocks}

response = send("claude-opus-5-5", messages)
details = response.stop_details
if details and details.type == "refusal":
    token = details.fallback_credit_token
    attempts = []
    if token:
        if details.fallback_has_prefill_claim is not False:
            attempts.append(([*messages, continuation(response.content)], token))
        attempts.append((messages, token))
    types = {block.type for block in response.content}
    if types.isdisjoint({"server_tool_use", "mcp_tool_use"}):
        attempts.append((messages, None))

    for index, (retry_messages, retry_token) in enumerate(attempts, start=1):
        try:
            response = send("claude-opus-4-8", retry_messages, retry_token)
            break
        except anthropic.BadRequestError:
            if index == len(attempts):
                raise
```